Without a saved copy of each message ID, a notice that Anthropic personnel viewed your content cannot be matched against your own records. The Claude Messages API puts a `msg_...` identifier in the `id` field of every response body, and your application needs to log it. Later, when Access Transparency delivers an `anthropic_access` event through the Compliance API Activity Feed, search those logs for the matching value. The event holds that value in `resource_details.id`.